"Channel not found" is all that a radio station's internal bot says when a producer asks how Claude is configured in the new weekend-show channel on Slack. The channel clearly exists, and the developer wants a useful answer in place of the error.

Reading a channel through the Claude Tag API (beta, Claude Enterprise organizations only) takes its `slch_` ID, which comes from a lookup by Slack ID. The bot should work through three steps:

1. Look the channel up by its Slack ID.
2. In a Slack Enterprise Grid, try the Grid's ID too.
3. If neither finds an `slch_` ID, read the channel's workspace with `include_inherited` set to `true`.

The last step works because a channel that isn't set up stores no settings and follows its workspace. The workspace's inherited values are what the bot should report.